Token spend on fetched webpages and PDFs drops when irrelevant material is thrown out ahead of the context window. Claude 4.6 and later models, along with Claude Mythos Preview, can do that by writing and running filter code, provided the request uses `web_fetch_20260209` or later, as in this Python SDK argument:

```python
tools=[{"type": "web_fetch_20260318", "name": "web_fetch"}]
```

The trade-off concerns Zero Data Retention: these versions lack Legacy ZDR and EFS ZDR eligibility by default. Both the savings and the restriction come from the web fetch capability called dynamic filtering.